`browser_state` is optional on most member results of the browser use tool (`browser_toolset_20260801`) in the Claude API. This block is how an application reports its browser tabs, and only the four tab-management members, `new_tab`, `switch_tab`, `close_tab` and `list_tabs`, need it on every successful result. For members such as `navigate` or `left_click`, send it when tabs opened or closed, when a different tab became active, when a title or URL changed, or when `state_changes` has side effects to list. Whenever it is sent, `tabs` holds every open tab rather than only the changed ones.